Browsing Anthropic's documentation over lunch, Chidi spots a company whose hosted tools would suit his real-estate listing writer, which runs on the Claude API. The listed services are described as designed to work with the Claude API, and he wonders whether that wording amounts to a recommendation.

It does not. The entries are example remote MCP servers: servers that provide remote access to services and tools through the MCP protocol, reached with the Anthropic MCP connector API. Being designed for the Claude API describes what they work with. They remain third-party services, and Anthropic does not own, operate or endorse them.

Chidi therefore makes the trust decision himself. He reviews the server's security practices and terms, and he connects only if he trusts it. After that he reads its documentation, gathers authentication credentials and follows the company's connection instructions.